An attendee who spoke only Japanese or only English could follow sessions in the other language through live simultaneous interpretation, offered in both directions for the whole event. Most talks were given in English, while the ones delivered in Japanese carried a mark on the agenda. For office hours, the language was English. These were the language arrangements at Code w/ Claude 2026 Tokyo.